# How to supply a Brave API key to web search in Claude Desktop on 3P

These steps configure a `websearch` entry under `managedMcpServers`, the managed-configuration key for MCP servers in Claude Desktop on 3P, so that the Brave key stays out of the configuration.

**1. Write the headers helper.** A headers helper is a script that prints the auth header to stdout as a JSON object. Brave reads its key from `X-Subscription-Token`. In this script, `get-search-key` stands for your own way of retrieving the key:

```sh
#!/bin/sh
key=$(/opt/acme/get-search-key) || exit 1
printf '{"X-Subscription-Token": "%s"}\n' "$key"
```

For Exa the header name would be `x-api-key`, and for Tavily it would be `Authorization` with a Bearer value. Only the `custom` provider goes without a required auth header.

**2. Point the entry at the script.**

```json
{
  "name": "search",
  "server": "websearch",
  "provider": "brave",
  "headersHelper": "/opt/acme/brave-auth.sh",
  "headersHelperTtlSec": 600,
  "headersHelperRefreshBufferSec": 90
}
```

**3. Keep the key out of `headers`.** That name → value object is for static routing and tenant headers, which the app sends only to the server's own origin. Credentials never belong in it.

**4. Choose the caching window.** The helper runs before each request, but its output is cached. `headersHelperTtlSec` is the number of seconds the headers are reused before the script runs again, and it defaults to 300. `headersHelperRefreshBufferSec`, which defaults to 60, makes the helper re-run mid-session that many seconds ahead of expiry. The entry above reuses headers for 600 seconds and refreshes 90 seconds early. Make sure the buffer exceeds the time the script typically takes to run.